**Tx hash in hand. Can Claude with Etherscan tell me whether it went through?**

Yes. The Etherscan connector lets Claude fetch a transaction by its hash, the identifier that points to one specific transaction, and then check that transaction's status and its receipt. Four of the connector's tools cover this work: `get_transaction_by_hash`, `get_transaction_status`, `get_transaction_receipt` and `get_transaction_receipt_status`. Give Claude the hash and ask about it in plain language, and it can use these read-only tools to retrieve the transaction details along with the status and receipt information that Etherscan provides.